Midway through a Claude Code session, Amara invokes her team's style guide skill, and the main conversation follows it. Then she hands part of the refactor to a helper, and the code that comes back shows no trace of the style rules.

The helper is a subagent, and a Claude Code subagent doesn't see the skills already invoked in the main conversation. It starts with a fresh, clean context. The exception is a fork, which starts with a copy of the conversation. A subagent that starts fresh can still find and invoke skills through the Skill tool, as long as it has that tool. To have the style guide present from the start, Amara can define a custom subagent in `.claude/agents` and list the skill in its `skills` field, which loads it when the subagent starts.